In Claude Code, zero data retention (ZDR) means that prompts and responses are not stored at rest after the response is returned, except where needed to comply with law or combat misuse. The tool is eligible through API keys under a Legacy ZDR arrangement or through a separate Claude Enterprise offering. One carve-out depends on a setting: when metrics logging is enabled in Claude Code, productivity data such as usage statistics is exempt from ZDR and may be retained.